A Messages API request that tries to turn off Claude's thinking fails with a 400 error when the model doesn't support the `thinking.type` value it sends. A model accepts `"disabled"`, `"between_tools"` or neither, so guessing is unreliable. The way to find out in advance is to retrieve the model through the Claude Models API and look at `capabilities.thinking.types`, where any value marked with `supported` equal to `false` is one to avoid.